**Q: Package installed. What's the shortest Swift code that gets an answer out of Claude with Claude for Foundation Models?**

Start with `ClaudeLanguageModel`, the entry point of this beta package. Build one with a model name and a credential, pass it to Apple's `LanguageModelSession`, and read `content` from the response:

```swift
import FoundationModels
import ClaudeForFoundationModels

let model = ClaudeLanguageModel(
  name: .sonnet5,
  auth: .apiKey(ProcessInfo.processInfo.environment["ANTHROPIC_API_KEY"] ?? "")
)

let session = LanguageModelSession(model: model)
let response = try await session.respond(to: "Suggest three names for a hiking app.")
print(response.content)
```

The session behaves as it would with any Foundation Models provider. The `.apiKey` credential shown here is for development; a shipped app needs App Attest or a proxy on your own back end.